An internal expenses tool built by Oluwaseun asks employees two things before filing a claim: a cost centre and a project code. Sometimes only the cost centre comes back. His server then fails the whole call, and the employee has to start over.

The tool is a Model Context Protocol (MCP) server, and its questions travel through Multi Round-Trip Requests (MRTR), introduced in specification version 2026-07-28. The server lists what it wants in `InputRequests` inside an `InputRequiredResult`, and the client retries with the answers. When a client omits some requested information and the server needs it to process the request, the server SHOULD reply with a fresh `InputRequiredResult` asking for the missing part, rather than returning an error. Oluwaseun's fix is to ask again for the project code. His server still MUST NOT assume that the client will answer or retry.